# Three connectors compared: what each adds to `/research-synthesis`

The research-synthesis skill belongs to the Design plugin in Anthropic's repository anthropics/knowledge-work-plugins, where it is defined in `design/skills/research-synthesis/SKILL.md`. It condenses user research into themes, insights and recommendations, identifying patterns, user segments and prioritized next steps. A connector links Claude to an outside tool. The skill names three categories of connector by placeholder, each written with a leading `~~`, and gives Claude two instructions for each. The instructions apply only if that category is connected.

| Placeholder | First instruction | Second instruction |
|---|---|---|
| `~~user feedback` | Pull support tickets, feature requests and NPS (Net Promoter Score) responses to supplement research data | Cross-reference themes with real user complaints and requests |
| `~~product analytics` | Validate qualitative findings with usage data and behavioral metrics | Quantify the impact of identified pain points |
| `~~knowledge base` | Search for prior research studies and findings to compare against | Publish the synthesis to the user's research repository |

The three differ in what they set the study beside. A user feedback tool brings in what users have complained about and asked for. With product analytics, the check is against behavior: usage data either supports a qualitative finding or does not, and it helps put a number on a pain point's impact. A knowledge base supplies earlier studies, and it is the only one of the three with an instruction to send the finished synthesis somewhere.

For unfamiliar placeholders, or to check which tools are connected, the skill points to the file CONNECTORS.md.